**Worked Example: Certificates for a List of Names with Orshot**

Suppose a course organizer has a list of participants and wants a certificate for each one. The organizer has connected Claude to Orshot, an API that renders images, PDFs and videos from templates, through the Orshot connector.

*Designing the template.* The organizer describes the certificate in a brief. Claude can create an Orshot studio template from a brief and refine it, showing interactive inline previews. The connector's tools include `orshot_create_template_design` and `orshot_duplicate_template`.

*Applying the brand.* Orshot keeps output on brand through the user's brand kit, which holds colors, fonts, images, videos and audio. The certificate can draw on the organizer's colors and fonts from that kit. If the design needs a picture, Claude can pull free stock photos, or free stock video, straight into it.

*Rendering the set.* Certificates are one of the outputs that Claude can render from a template plus the user's data, alongside OG images (link preview images), ad creatives, invoices, carousels and reels. For many recipients, Claude can batch render personalized variations, and certificates for a list of names is the case Orshot itself gives. Two tools carry batch rendering in their names: `orshot_batch_render` and `orshot_batch_render_template`.

*Rendering again later.* If one participant needs a replacement, the organizer can ask for another render with the same template and the same data. Orshot's listing calls its rendering deterministic: a given template combined with given data produces the same output every time. On that claim, the replacement matches the original.